# Questions developers ask about signing in with Claude

Signing in with Claude lets a person sign up for a product with their Claude account while adding that product's remote MCP connector, which needs a Verified listing.

**Does my product ever see the person's Claude login credentials?**
No. The credentials that someone uses to sign in to Claude are never passed to your product. You receive an ID token with the details they approved.

**Can my app run Claude on the person's behalf or charge them after they approve?**
Not from a sign-in that asks only for the user identifier, email address and name. Approving those details grants neither ability.

**We use Claude only through a cloud platform. Is that enough?**
You need to create a separate organization. The option requires a Claude Platform account, meaning a Claude Console organization on the Claude API where you have the Admin role.

**How does my server identify itself?**
You create an OAuth app in that Console organization, and your server authenticates as the app. A client secret and a signed JWT are the two methods.

**A vendor hosts our login. Are we ruled out?**
Hosting isn't the test; control is. You qualify on this point if you can change the authorization server's authorization endpoint, login page and permission screen. Expect to need a test server and a domain of your own, among other items, to build and publish.

**Is the feature stable?**
It is a Beta Service, which means prerelease software governed by your agreement with Anthropic, such as the Commercial Terms of Service, and by the Service Specific Terms. During the beta its endpoints, parameters and behavior can change, and it might not be suitable for production use.